**What does `block_not_recorded` mean?**

*Got a 503 with this code while blocking a directory connector. Retry?*

Yes, repeat the call. From the Set Connector Request Block endpoint (`POST /v1/organizations/connector_request_blocks/{directory_connector_id}`), a `503` with error code `block_not_recorded` tells you that every member waiting on the connector was denied, but the Connector Request Block, the record that stops members from asking for the connector, was not recorded. The repeat finishes it.

There is one exception. If the connector directory has stopped showing the connector in the meantime, the repeat returns `404`. In that case, deny the connector's Connector Request with `block`, which sets the block instead. This applies to the Claude API's Connectors API, which is in beta for Claude Enterprise organizations only.